**GC AI**

GC AI is a legal platform built on Claude and tailored for in-house legal teams. In its listing in the Powered by Claude directory on claude.com, where it is tagged Business intelligence, the company says it uses Claude to power contract analysis, redlining and legal research workflows. It names three elements of its approach: domain-specific prompting, system-level context and enterprise-grade guardrails. GC AI claims that these deliver faster and more accurate legal outcomes.